**Shut down and replace: the goal after an MCP tunnel breach**

Shutting a tunnel down and putting a replacement in its place is how a Claude Enterprise organization handles a breached MCP tunnel. The reason is what a thief can do with stolen credentials. Someone who gets a certificate's private key from the tunnel stack, together with the tunnel's connect token, can run their own proxy, have Anthropic trust it, and read the organization's requests. The shut-down-and-replace procedure is called the response to a compromise.